Mei, a QA engineer, keeps everything test-related under `tests/`. She has written eval cases for her team's Claude Code plugin and stored them in `tests/evals/`, but the default directory for a plugin's eval cases is `evals/`.

Instead of moving them, she names the directory in the plugin manifest, `.claude-plugin/plugin.json`. The `experimental.evals` key takes a path or array of paths, relative to the plugin root, for eval cases kept outside the default location.

```json
{
  "name": "review-kit",
  "experimental": {
    "evals": "./tests/evals/"
  }
}
```

To try a draft set of cases stored somewhere else, she passes the `--eval-dir` flag to `claude plugin eval`, which overrides the manifest value. The key sits under `experimental`, so its manifest shape may still change.